An HR coordinator is planning the first day for a new sales hire and wonders how to get that person using the team's working routines without weeks of shadowing. OpusClip's revenue team solved this with something it already had, per Anthropic's case study: a shared GitHub repo of Claude Code skills, each a packaged workflow that includes its own instructions. The repo doubles as onboarding. New team members clone it on day one and immediately have access to every workflow the team has built, including these commands:

```
/renewal-analysis
/morning-brief
/call-coaching
```

This works as training because each skill teaches its process as it runs it.